A wrapper function that always fills in default sampling values can cause 400 errors once it points at Claude Opus 5.6. The presence of the parameter is enough, so a default value offers no protection. Teams migrating Messages API code from Claude Opus 4.1, 4.5 or 4.6 describe the behavior they want in the prompt and delete the sampling fields from the request. The three fields to delete are `top_k`, `temperature` and `top_p`.